**Setting up the federation rule for my `ant apply` job in GitHub Actions. What goes in `subject_prefix`, and which workspaces do I enable?**

Enable the Workload Identity Federation rule for one workspace only: the one recorded in `claude-lock.json`, the lockfile `ant apply` keeps for your Claude API resources. With a single workspace enabled, the token exchange doesn't need a workspace ID.

The rule's `subject_prefix` must match the `sub` claim of the job's identity token. When the job names a GitHub environment, as in `environment: agents-prod`, that claim is:

```text
repo:<owner>/<repo>:environment:agents-prod
```

Protect that environment in GitHub as well, with required reviewers and access from `main` only.